**Moving from the Messages API to Managed Agents: does my size check come along?**

*We've run on Claude's Messages API for a long time and measure every prompt before sending it. I assume that step carries over once we switch to Managed Agents?*

It does not carry over. Token counting, the Claude Platform feature that reports a message's input tokens before you send it, is not available in Managed Agents. The feature is offered for the Messages API, where the `/v1/messages/count_tokens` endpoint takes the same structured inputs as message creation and returns an estimated total. Any part of your system that still builds Messages API requests can keep its pre-send check. Plan the Managed Agents part without relying on this feature.